**Disconnecting a workspace in Claude Tag**

Disconnecting a Slack workspace is an Owner action that deletes the data Claude Tag stores for that workspace on Anthropic's side. The deletion covers:

- Sessions and transcripts, including members' direct-message conversations there
- Channel, workspace, and direct-message memory
- Routines set up in its channels, and artifacts published from them
- Scopes, with their instructions and bundle bindings
- Members' account links between Slack and Claude

On Enterprise Grid, account links stay while the Grid itself, or another workspace in it, is still connected to the organization. Pairing the same workspace to the same organization again within a few minutes can cancel the deletion.